**I keep seeing the name Claude Duet and I'm new to all this. What does it actually do, and what's "proactive" supposed to mean?**

Claude Duet is an agent from Anthropic, meaning software that carries out tasks for you. "Proactive" describes how the work begins: Claude Duet checks the tools that are connected to it, such as your email and your calendar, and picks up tasks without waiting for you to ask. Anthropic's own wording is "our proactive agent that checks connected tools like your email and calendar and picks up tasks without waiting to be asked." The product left research preview on December 10, 2026, and is offered on the Pro, Max, Ultra, and Team plans.